**Q: I'm an ML engineer supporting a biology team, not a scientist myself. Is the ToolUniverse thing for Claude useful to someone in my seat?**

Yes. Data scientists, ML engineers, and platform and infrastructure engineers are one of the groups that the ToolUniverse integration is meant for. It offers them three things. The first is access to domain-specific tools without custom development. The second is rapid prototyping of AI agents for science. The third is integration of scientific data into ML workflows. ToolUniverse gives Claude more than 600 vetted scientific tools and is available as a desktop extension in the Claude Desktop App, with a separate ToolUniverse guide for people who work in Claude Code.